A travel planning app keeps long chats with Claude and shortens them when the user taps a "tidy up" button. In chats where Claude ran slow fare searches that reported back later, the button triggers a 400 error from the Messages API: `` `compaction` cannot be used with a running or late `tool_result` ``. The developer is puzzled, because every search finished long ago.

The button sets the `compaction` parameter, which belongs to compaction on demand. The fare searches were async tool calls, so `messages` contain a running result (`status: "running"`) or a late result, which follows an earlier result of the same call. The API refuses `compaction` whenever such results are in `messages`, and this holds even after every call has ended.

The fix is to leave the `compaction` parameter out of requests whose `messages` contain those results.